Whenever its GitHub token was swapped for a fresh one, the team behind a weather dashboard for sailors tore down the agent's working session and began again from nothing. They assumed the credential was fixed at startup.

Claude Managed Agents makes that restart unnecessary. Once a session exists, a developer can do two things with its GitHub repository resources while it keeps running: list them, and rotate their authorization tokens. Rotating means replacing the token that a mounted repository uses with a new one. In the Python SDK, `client.beta.sessions.resources.list()` returns the resources, and `client.beta.sessions.resources.update()` accepts the new `authorization_token` for a given resource ID.

One limit remains: the set of mounted repositories itself cannot change without a new session. GitHub access in Managed Agents is in beta and needs the header `managed-agents-2026-04-01`.